**Timeline: the opening stages of a dream's life**

In Claude Managed Agents, a dream (research preview, Claude API) is an asynchronous job that builds a reorganized memory store from an agent's existing store and past sessions. Code that consumes dreams has to expect the resource to fill in gradually.

**Stage 1: the create call returns.** The response is the complete `dream` resource, although no work is reflected in it yet. Its `status` is `"pending"` and `created_at` holds a timestamp. These are the other fields that show the starting state:

```json
{
  "outputs": [],
  "model": { "id": "claude-opus-5-6" },
  "session_id": null,
  "ended_at": null,
  "archived_at": null,
  "usage": {
    "input_tokens": 0,
    "output_tokens": 0,
    "cache_read_input_tokens": 0,
    "cache_creation_input_tokens": 0
  },
  "error": null
}
```

All four token counters begin at 0. The model is reported as an object with an `id` key, so a parser should read the name from inside it.

**Stage 2: the status becomes `running`.** For a brief period, `outputs` (`Outputs` in C# and Go) can still be an empty array. This is expected, because the workflow has yet to finish cloning the input memory store.

**Stage 3: the clone exists.** Shortly after the dream starts running, the output store's ID shows up in `outputs`. That ID belongs to a different store from the one passed in.

**At every stage:** the input memory store is unchanged. The dream's result lands in the output store, which can be reviewed afterward and thrown away if the reorganization is poor. A program that needs the output ID should check that `outputs` has an entry before reading from it.